Claude Opus 4.6 is a legacy model in Anthropic's Opus line, and its lifecycle status reads "Active (legacy)". It was released on February 5, 2026, and it will not be retired sooner than February 5, 2027. Developers can still call Claude Opus 4.6, but Anthropic suggests that they consider migrating to Claude Opus 5.6, which is the current Opus model.